The CKEditor plugin for Claude adapts to the project in which it is used, according to its marketplace listing. It detects three things about an existing project's setup: the Node version, the bundler and the framework. The steps that it then gives for integrating the CKEditor 5 rich-text editor are tailored to what it has detected.